**Zoom plugin virtual-agent skill: current semantics, legacy symbols**

The virtual-agent skill belongs to the Zoom plugin, a partner-built Claude plugin in anthropics/knowledge-work-plugins for planning, building and debugging Zoom integrations. Its advice on naming drift has two parts. Zoom Virtual Agent integration code should follow the semantics of the current docs, and it should map the legacy symbol names that appear in the samples. `ZMLiveSDKWebviewController` is one such legacy name, alongside the terms "virtual-assistant" and "liveSDK".